Some failing tests are expected when the summarization evaluation in Anthropic's claude-cookbooks repository is first run, because its authors built it to be moderately challenging. Rate limits are a second thing to plan for: a complete run of the suite may need limits higher than normal, so running just a subset of the tests in Promptfoo is the suggested option. Both notes appear in `capabilities/summarization/evaluation/README.md`.